A technical editor is reviewing a long equipment handbook. Copying its text out flattens everything: headings blur into body text, tables lose their identity, and he can no longer tell which page a passage came from. He wants the content broken up while keeping track of what each piece is.

The partition step of Unstructured Transform, a plugin in the Claude marketplace, does this. Partitioning means splitting a document into structured elements, and the plugin's listing names five kinds: titles, paragraphs, tables, lists and images. The elements come with layout and page metadata, so information about arrangement and page travels with the content. Partitioning is the first stage of the plugin's configurable pipeline, ahead of optional enrichment, chunking and embedding generation.